**I have an 800-document archive, about 600,000 words in total. Will it fit into Claude Fable 5's window in one go?**

Probably not. Claude Fable 5 has a 1M-token context window, and on the current tokenizer, which arrived with Claude Opus 4.7, 1M tokens works out to roughly 555k words or 2.5M Unicode characters. Your 600,000 words would overshoot that estimate.

If you remember a larger figure, it comes from older models: those that predate the current tokenizer fit about 750k words into 1M tokens. For smaller planning, 200k tokens is roughly 150k words. All of these are approximations, so check your archive's character count against the 2.5M figure as well.